Why would the twentieth turn of a photo-review session with Claude be heavier and slower than the second? Each API request repeats the whole history, and any picture embedded as base64 along the way is repeated with it, byte for byte. Inline images are therefore a likely cause when size and latency climb. On platforms that permit more than base64 (Amazon Bedrock and Claude Models on Google Cloud (Google managed) do not), the fix is to upload the images to the Files API and reference each by `file_id`.